`addin.access` and `file.upload` are slugs for the Claude Office add-in's `disabled_features` key, the list of features an admin locks. `addin.access` acts as a kill switch: the add-in refuses to run. `file.upload` blocks attaching files to the conversation. Because `addin.access` almost always wants to be limited to a document `resource`, it is normally set through access policies (the `access_policies` key), and `file.upload` is usually scoped by `resource` in the same way.